The client secret method lets a confidential app (one with a back end) authenticate for signing in with Claude (beta). Click **Create client secret** on the app's **Client authentication** tab, follow the prompts, and copy the value, because the Claude Console displays it only once. Store it on the back end, never in source code. In requests, it travels in the body as `client_secret`, replacing the `client_assertion_type` and `client_assertion` fields. HTTP Basic authentication is unsupported.